Context (1M tokens) and synchronous max output (128K) don't separate the current Claude models outside the Opus tier, but price does. From $0.10 input / $0.50 output per million tokens buys Claude Haiku 5.5, with June 2026 reliable knowledge, `medium` default effort on the Claude API, and thinking marked simply adaptive. At $2 / $10, Claude Sonnet 5.6 offers October 2026 knowledge, `medium` effort, and always-on adaptive thinking. The $8 / $40 option, with a `high` effort default, always-on adaptive thinking, and a June 2026 cutoff, is Claude Fable 5.2.